**Task budgets: which Claude Opus 5.6 migrations suggest them**

Task budgets are recommended as something to try for agentic work once Messages API code has moved to Claude Opus 5.6. The feature is in beta. The suggestion goes to five starting models, meaning the model your code ran on before: Claude Opus 4.8, Claude Opus 4.7, Claude Opus 4.6, Claude Opus 4.5 and Claude Opus 4.1. The migration checklist doesn't include the item for code coming from Claude Opus 5, Claude Opus 5.5 or the Sonnet models it covers.